A developer's contract-review app sometimes sends Claude very long bundles of documents. She suspects that these make up much of the bill and has been estimating their share from her own request logs.

The Claude API's beta Get Cost By Dimension endpoint splits cost by context-window pricing tier. The tiers are `0-200k` and `200k-1M`. To compare them side by side, she groups by tier:

```
GET /v1/organizations/analytics/cost?starting_at=2026-04-01T00:00:00Z&group_by[]=context_window
```

To look at the upper tier alone, she uses the `context_windows[]` filter, here combined with a per-model breakout:

```
GET /v1/organizations/analytics/cost?starting_at=2026-04-01T00:00:00Z&context_windows[]=200k-1M&group_by[]=model
```

Both requests need an API key with the `read:analytics` scope or an Admin API key.